Readings from a greenhouse climate controller travel through a message queue that parses and rewrites every payload. A vent setting that Claude requested as `1` comes back as `1.0`, and the keys of the tool input arrive alphabetized. The developer suspects the queue of ruining Claude's saved reasoning and considers storing raw bytes for these fields.

Neither change matters to preserved thinking on the Claude API. Its prefix check, which confirms that the conversation before a replayed `thinking` block is unchanged, ignores JSON key order and treats `1` and `1.0` alike. These two tool inputs match:

```json
{"zone": "north", "vent": 1}
```

```json
{"vent": 1.0, "zone": "north"}
```

If thinking is being invalidated, the cause lies elsewhere. Capturing requests at the HTTP layer, rather than rebuilding them from application objects, shows what was really sent.